# Decision guide: which `tool_result` to write for an async tool call

Async tools on the Claude Messages API let an application reply `"status": "running"` to a slow call and report the outcome in a later `tool_result` with the same `tool_use_id`. For each way a call can end, this guide gives the result a Python loop should produce.

**Is an input missing or the tool name unknown?** Answer at once with `"status": "failed"` and text such as "Missing input: package".

**Did the tool raise while being run or started?** Catch the exception and turn it into a failed result. Letting it escape the loop would discard Claude's current response and the late results gathered so far.

**Did background work finish?** Send its output with no `status`, or the error text with `"status": "failed"`.

**Is the program exiting with work in progress?** Handle it in a `finally` block. First collect finished calls into a list, `unsent`. Then mark the rest and halt the work. Here `running` holds futures by call id, `packages` holds each call's package name, `stop` is a `threading.Event` and `executor` is a `ThreadPoolExecutor`:

```python
for tool_use_id in running:
    content = f"{packages[tool_use_id]}: This tool call was stopped before it finished. Its outcome is unknown."
    unsent.append({"type": "tool_result", "tool_use_id": tool_use_id, "content": content, "status": "failed"})
stop.set()
executor.shutdown(wait=False, cancel_futures=True)
```

Add `unsent` to `messages` without making a request. Those results count if you save the conversation and resend it later.

Two content rules apply across these cases. Include what identifies the work, as the package prefix above does, because it can help Claude distinguish one call from another even when a call failed or was stopped. Handle real tool output as untrusted text: state where it came from and convert `<` to `&lt;` and `>` to `&gt;`, whether it appears in a success result or is quoted inside an error.